Claude for Excel comes with a preloaded starter set of skills, which are one-click workflows, that Anthropic shipped to cover the work that comes up most often in financial analysis. The set handles four areas: auditing a model for formula errors and balance-sheet integrity; building and populating LBO (leveraged buyout), DCF (discounted cash flow), and 3-statement model templates; running comparable company analyses; and cleaning messy spreadsheet data in a range, the active sheet, or a whole file.